To move a conversation between Claude models without breaking preserved thinking, treat the switch as a routing change and leave the history alone. Every model in the route receives identical `messages` with all thinking blocks intact, apart from omitting `role: "system"` messages for a model that rejects them. The Claude API itself leaves out any block the current model cannot read. Nothing about the binding configuration needs toggling either: keep sending the beta header and the `block_binding` field before, during and after the switch.